**Q: I'm new to Claude and want a little habit tracker. If Claude makes one, will my entries vanish when I close it and come back tomorrow?**

They don't have to. Claude would build the tracker as an artifact, which is a standalone item such as a small interactive tool that opens beside your conversation. Artifacts can store data between sessions, and that's what makes journals, trackers, and collaborative tools possible.

Data storage depends on your plan. It's available on Pro, Max, Ultra, Team, and Enterprise, on Claude on the web and Claude Desktop. On the Free plan you can create artifacts in a chat, but storing data in them isn't included.